**Claude Enterprise domain claim: my only choice is starting fresh. Why can't I bring my data over?**

"Bring what you can," the option that moves personal-account data into the Enterprise workspace, isn't available when your organization has turned on HIPAA readiness or customer-managed encryption keys (CMEK). With either one on, starting fresh is your only option: your data doesn't move, and your personal Claude account closes and its data is deleted.

If you want a copy, export your data before the claim's deadline. The export leaves out copies of your artifacts and the original files you uploaded. Your paid subscription is handled the same way as in any other domain claim.